A request such as "Build a custom video UI for a Zoom meeting on web" mentions video but concerns an actual Zoom meeting, so it should not be routed to `zoom-video-sdk`. The signal to look for is the word "meeting" appearing together with custom UI, video, layout or embed. In the partner-built Zoom plugin in `anthropics/knowledge-work-plugins`, the routing skill `zoom-general` treats that combination as a reason to prefer `zoom-meeting-sdk-web-component-view`, its path for a custom web interface on a real Zoom meeting.